**My agent wrapped up its deploy and drafted the release note. I figured the conversation record vanishes once the work is done. Do I need to clean anything up?**

The record doesn't vanish when the work ends. Sessions in Claude Managed Agents are stateful resources, and their transcripts persist until you delete them. That holds for sessions that use async tools, the beta feature that lets the agent keep working while tool calls such as your deploy are running.

If you want to keep the transcript of that session, leaving it alone keeps it. If you want it gone, you have to delete it yourself. On a related point, async tools are not eligible for zero data retention (ZDR), except for self-hosted Managed Agents under Legacy ZDR.